**Q: I'm fairly new to Claude Code and keep hearing that you can extend it with "plugins." When did that arrive, and how do I manage them?**

The Plugin System was released in Claude Code 2.0.12. It extends Claude Code, Anthropic's agentic coding tool, with custom commands, agents, hooks and MCP servers that come from marketplaces. That release introduced these commands for plugin management:

```
/plugin install
/plugin enable/disable
/plugin marketplace
```

A separate command checks a plugin's structure and configuration:

```
/plugin validate
```

Anthropic's changelog for 2.0.12 points to the plugin documentation at https://code.claude.com/docs/en/plugins and to an announcement blog post at https://www.anthropic.com/news/claude-code-plugins.